**Q: I'm new to Zoom Contact Center and may end up building for both a website and a phone app. Is there one way to structure the code that works everywhere?**

The partner-built Zoom plugin for Claude, in Anthropic's knowledge-work-plugins GitHub repository, describes one. Its document "Contact Center Architecture and Lifecycle," under `skills/contact-center`, defines a stable architecture pattern meant to work across Contact Center app, web, and mobile integrations.

The pattern has four layers:

1. **Integration Surface:** where the integration runs.
2. **Engagement State Layer:** the current engagement, its status, and its draft data.
3. **Channel Service Layer:** the channels, such as Chat and Video.
4. **Persistence Layer:** where state is cached or stored.

Your website and your phone app would be different integration surfaces within the same four-layer pattern.